Marta maintains a support bot for a furniture retailer. The bot is a Claude Managed Agents agent on Amazon Bedrock, and her team has edited it several times. She keeps a spreadsheet of revisions by hand, and it has drifted out of date.

The List Agent Versions endpoint for Amazon Bedrock, part of the beta Claude API, can replace the spreadsheet. It is a GET request scoped to a single agent, and it returns that agent's versions:

```
GET /anthropic/v1/agents/{agent_id}/versions
```

Marta puts her bot's ID in place of `{agent_id}` and sends the request. The versions come back in an array named `data`. Because the path names one agent, she makes a separate call for each agent whose history she wants to see.